An organization's `ask` setting on a claude.ai connector tool overrides allow rules in Claude Code, provided that the setting reaches Claude Code in your session. Allow rules for that tool then have no effect, and Claude Code prompts each time Claude calls it, including in the `auto` and `bypassPermissions` permission modes. Two cases end in a denial rather than a prompt: `dontAsk` mode, and a `-p` run with nothing to answer the prompt.